**SSH's default state on Team and Enterprise plans**

SSH is on by default for Team and Enterprise organizations other than HIPAA organizations, whether or not Claude Science has been set up. This matters for organizations that use **Chat and Cowork unified** or Cowork in the cloud. In those organizations, a member who adds an SSH connection in the **Code** tab of the Claude desktop app can let Claude use that machine in chats and tasks.